The Code with Claude session led by GitHub CPO Mario Rodriguez and Anthropic's Brad Abrams covered a range of techniques used by GitHub's Copilot team, running from caching and evaluation to the Advisor strategy, which the session page called new. Anthropic presented the talk as a place to pick up patterns that developers can apply to Claude-powered products of their own.